Andriy runs a coffee equipment shop on Horoshop (Хорошоп) with no staff. Each morning brings a mixed pile: new orders, parcels that need tracking numbers, prices to check and a shelf that needs restocking. He wants one helper for the whole day rather than for a single task.

Store Manager for Horoshop by MakeBox, a plugin in the Claude marketplace, includes makebox-horoshop-manager, which fits that wish. According to the listing, it runs a seller's own Horoshop online store from chat. It reviews the day, processes orders and tracking numbers, keeps prices, stock and the catalog in order, and prepares sales and purchase lists. Andriy can begin with the review of the day and move on to orders in chat. The plugin's listing says the seller approves every change.